**Decision guide: does your Claude application need RAG, and where should you start?**

*Do the questions depend on your own business context?* Claude handles many kinds of tasks well, yet it may struggle with queries that are unique to one organization. If users ask about things recorded in your internal knowledge base or customer support documents, Retrieval Augmented Generation (RAG) fits the need. RAG lets Claude use those documents, and its domain-specific answers get significantly better as a result.

*Does your workflow resemble a common RAG use?* Anthropic's Claude Cookbook RAG guide of July 2, 2024 lists several areas in which enterprises build these applications. They include financial and legal analysis, customer support, and Q&A over internal company documents. The list is not exhaustive, so a workflow outside it can still be a candidate.

*Are you building a first version?* The guide's starting point is a basic RAG system with two named parts: a vector database held in memory, and embeddings supplied by Voyage AI. To follow along, you will need a Voyage AI API key as well as an Anthropic API key.

*Do you have a basic pipeline that you want to improve?* Two advanced techniques are demonstrated for that purpose. One is summary indexing, and the other is re-ranking, which Claude performs. The guide introduces summary indexing first and then combines it with re-ranking.